**Q: A single DCF price feels fragile to me. Does the initiating-coverage skill stress the assumptions at all, and if so which ones?**

It does, and the step is marked CRITICAL. The Task 3 valuation workflow of the initiating-coverage skill, in Anthropic's financial-services repository, tells Claude to build two two-way sensitivity tables, both showing price per share. The first varies WACC (weighted average cost of capital) against the terminal growth rate. The second varies revenue CAGR (compound annual growth rate) against the terminal-year EBITDA margin. Each table notes its base case. In the illustrative versions, the first table's base case is a WACC of 10.8% with 2.5% growth, giving $46, and the second's is a 25% revenue CAGR with a 32% EBITDA margin, giving $56.